**`vault.id()` and the calls that consume it**

`vault.id()` returns the identifier of a Claude Managed Agents vault, a beta container for MCP server credentials, in the Anthropic Java SDK. The value has the prefix `vlt_`, as in `vlt_01ABC...`. It is the first argument when adding a credential, the argument when archiving the vault, and the value given to `.addVaultId(...)` when a session is created.

```java
client.beta().vaults().credentials().create(vault.id(), credentialParams);

var session = client.beta().sessions().create(SessionCreateParams.builder()
    .agent(agent.id())
    .environmentId(environment.id())
    .asyncTools(BetaManagedAgentsSessionAsyncToolsEnabledParams.builder().build())
    .addVaultId(vault.id())
    .build());

client.beta().vaults().archive(vault.id());
```

`credentialParams` stands for a `CredentialCreateParams`.